The head of operations at a chain of garden centres is asked whether his managers can work with the company's planning figures from inside Claude. He has two questions: what could they do with the figures, and would a regional manager end up seeing numbers that are normally closed to her?

The Pigment connector's listing in the Claude marketplace answers both. According to that listing, users can query metrics, surface insights, generate forecasts and create reports from the data in their Pigment workspace. On access, the listing states: "All requests respect your existing permissions and access controls." By that description, a request made through the connector follows the permissions the user already holds. Those existing controls therefore govern what the regional manager can reach when she asks for a forecast or a report.